**Why MCP Releases on a Fixed Calendar**

SEP-3398, titled Release Cycle Updates, is a Process proposal for the Model Context Protocol (MCP). It was created on 2026-09-17 and accepted on 2026-10-14. An SEP is a numbered MCP proposal, and this one concerns when specification releases ship.

The proposal sets a release every six months, generally on the last Tuesday of March and September. The reason given is that implementers need a regular planning horizon. Each cycle lasts eight months, which is longer than the gap between releases, so consecutive cycles overlap by two months. During the overlap, one release finishes stabilization while the roadmap for the next is prepared.

Dates stay fixed and scope moves. When a proposal is unfinished, it goes to a later release and the publication date does not slip, because a delay would make the following release harder to plan. A deferred proposal gets another opportunity, and its missed deadline does not count as a rejection.

Every milestone is stated in months, such as SDK beta at 1.5 months before release and hard freeze at 1 month before release. A single unit makes the timeline easy to compare. These figures are not the precise deadlines, which come from the calendar published for each cycle.

A primary and a secondary release manager coordinate each cycle, and the secondary becomes primary for the next one. Time spent as secondary prepares that person to lead. To begin the cadence, SEP-3398 proposed moving the release targeted for December 2026 to late March 2027 (March 30, subject to confirmation in the transition calendar). The move creates time to introduce the calendar and readiness milestones while crediting planning already performed.